**Q: `getMeetingContext()` works in meetings but fails when I open my Zoom App from the main Zoom window. Why?**

That failure is expected. In the main Zoom window, outside a meeting, the app's running context (the surface it is loaded in) is `inMainClient`. The Zoom Apps SDK reference in the partner-built Zoom plugin, in Anthropic's knowledge-work-plugins repository, names the key limitation there: no meeting context, no participants and no sharing. No meeting APIs are available, so `getMeetingContext()` will fail.

This surface is used for dashboards, settings and pre-meeting setup. `getUserContext()` still works, and `connect()` can still be used to sync with a meeting instance of the app later.

```javascript
if (configResponse.runningContext === 'inMainClient') {
  const user = await zoomSdk.getUserContext();
  console.log('Name:', user.screenName);
}
```

The `configResponse` object comes from `zoomSdk.config()`.